After a reorganization at an insurance software firm, Tomasz finds that a disbanded team's access group still has its own Claude Code rules attached. He wants to look at them once, save a copy, and then remove them.

Both steps are in the Anthropic TypeScript SDK under the beta resource `client.beta.organization.claudeCode.managedSettings.rbacGroups`, which holds Claude Code managed settings per RBAC (role-based access control) group. `retrieve` and `delete` share the path `/v1/organizations/claude_code/managed_settings/rbac_groups/{rbac_group_id}`, using GET and DELETE respectively, and both take the group ID first.

```typescript
const saved = await client.beta.organization.claudeCode.managedSettings.rbacGroups.retrieve(rbacGroupID, { ...params });
const removed = await client.beta.organization.claudeCode.managedSettings.rbacGroups.delete(rbacGroupID, { ...params });
```

The return types differ: the read gives `BetaClaudeCodeRBACGroupManagedSettings`, while the deletion gives `BetaDeletedClaudeCodeRBACGroupManagedSettings`. `params` stands for the request parameters.